**Q: We're on Claude Platform on AWS. Do I just send my bearer token to api.anthropic.com to change compliance settings?**

On Claude Platform on AWS the request looks different. It goes to a regional AWS host and is signed with SigV4 using AWS credentials. The path of the beta Update Compliance Settings endpoint, `/v1/organizations/compliance_settings`, and the JSON body are the same:

```bash
curl https://aws-external-anthropic.$AWS_REGION.api.aws/v1/organizations/compliance_settings \
    -H 'Content-Type: application/json' \
    -H 'anthropic-version: 2026-10-21' \
    --aws-sigv4 "aws:amz:$AWS_REGION:aws-external-anthropic" \
    --user "$AWS_ACCESS_KEY_ID:$AWS_SECRET_ACCESS_KEY" \
    -H "x-amz-security-token: $AWS_SESSION_TOKEN" \
    -H "anthropic-workspace-id: $ANTHROPIC_AWS_WORKSPACE_ID" \
    -d '{
          "state": {
            "type": "enabled"
          }
        }'
```

The region appears in both the hostname and the signing string. The session token travels in `x-amz-security-token`, and the workspace ID in `anthropic-workspace-id`. This body enables the Compliance API and begins capturing organization activity events.